**Fewer approvals in Claude Code for HIPAA-configured organizations**

Members of a Claude Enterprise organization can let Claude Code work with fewer approvals, in the terminal or in Claude Desktop's Code tab, while the HIPAA configuration is applied and still be covered by Anthropic's Business Associate Agreement (BAA). The HIPAA configuration is the setting that places those local sessions under the BAA. An organization that does not want this option can switch it off through managed settings; otherwise it stays available. The option is bypass permissions mode.